The cleanup job of a greenhouse-monitoring service retires an old agent and logs when that happened. In the log, the time shows up inside a wrapper instead of as a bare value, and the developer was about to trim the extra characters with string handling.

No trimming is needed. In the Java SDK for Claude Managed Agents, `client.beta().agents().archive(...)` takes an agent ID and returns an object on which `archivedAt()` is optional. The method hands back a container, and the code unwraps it to get the time of archiving, for example with `orElseThrow()`:

```java
var archived = client.beta().agents().archive(agent.id());
var retiredAt = archived.archivedAt().orElseThrow();
System.out.println("Sensor agent retired at " + retiredAt);
```

Here `client` is the Anthropic client, the call is in its `beta()` namespace, and `agent` is the agent being archived. After the unwrap, `retiredAt` holds the value itself and can go straight into the log line.